A backend developer maintains a home-built proxy that only passes headers and body fields it recognizes. After Claude Desktop on 3P (third-party deployments) was pointed at it, the logs began showing an unfamiliar beta value and a content block type his validator had never seen.

These come from MCP tool search, the feature that loads MCP tool schemas on demand instead of inlining them all into the context window. When it is on, sessions add three things, together called the tool-search request shape:

- the `tool-search-tool-2025-10-19` value in the `anthropic-beta` header
- deferred tool loading
- `tool_reference` content blocks

For tool search to work, his proxy needs to accept all three. If it refuses the shape with HTTP 400 or 422, the session resends without tool search. Any other status makes each message fail until `toolSearchEnabled` is `false` and users quit and reopen Claude Desktop.